An edited plan should survive when you rerun the parsing code in the Claude Cookbook's Python recipe for synthetic test data. The plan is the reasoning that Claude writes in `<planning>` tags before it outputs a test case. The recipe locates it in the response string with `re.search(r"<planning>(.*?)</planning>", result, re.DOTALL)`, but it saves the match only if no plan has been stored so far. The guard is the condition `if planning_match and not planning_text:`. When that condition passes, the matched text is put back inside `<planning>` tags and assigned to `planning_text`.